A backend engineer, Tomás, comes back from a long weekend with a new caching bug. His habit is to drop new work into the long thread that handled the API layer last week, reasoning that it already knows the code. His usage jumps each time he does this.

In a Claude Code project (Projects is in public beta on Pro, Max, Ultra, Team, and Enterprise plans), each thread is a session Claude runs for a task. When a follow-up reaches an idle thread, the thread re-reads its whole conversation. So when a thread has been idle longer than the cache lifetime, Tomás should ask Claude in the project conversation to start a fresh thread for the new work. A fresh thread can use less, and it still begins with the project's instructions.